`project` is the option of the TypeScript `AnthropicGoogleCloud` client (package `@anthropic-ai/google-cloud-sdk`) that holds the GCP project id. The client uses it to derive the base URL for Claude Models on Google Cloud (Anthropic managed). The environment variable `ANTHROPIC_GOOGLE_CLOUD_PROJECT` can supply the value instead. If neither is set and no `baseURL` is given, the client resolves the project lazily from the Google credentials, at or before the first request.

```ts
const client = new AnthropicGoogleCloud({
  project: 'my-gcp-project', // or ANTHROPIC_GOOGLE_CLOUD_PROJECT
  workspaceId: 'wrkspc_...',
});
```